The gateway team at a bicycle-parts wholesaler announces that its model gateway now passes along extra request fields and beta headers untouched. The developer of a reorder-forecasting agent wonders whether any default is worth revisiting.

One is. On a self-hosted Claude Managed Agents server, `inference.thinking_binding` lets a model keep its earlier reasoning across calls by sending the `thinking.block_binding` field and the `thinking-binding-controls-2026-08-01` beta. It defaults to `true`, but to `false` with the `gateway` provider. If the gateway uses `format: anthropic-messages` and forwards both the field and the beta, turn the setting on.

The opposite case also calls for a change: if turns fail because the provider or gateway refuses the field or the beta, turn it off. Not every refusal fails a turn, since the server resends some refused calls without them. While it is off, models that omit thinking text by default lose earlier reasoning with no error.